Descriptive document names are a best practice for Claude projects, the workspaces in the Claude apps where uploaded files form a knowledge base that Claude references in every chat. The practice is to give each file a name that says what it contains. For a sales report covering the fourth quarter of 2025, "Q4-2025-Sales-Report.pdf" is the name to choose, in preference to a generic one like "report.pdf".